Claude Opus 5 (`claude-opus-5`) has fast mode as a research preview only. Fast mode is the premium-priced setting that raises output tokens per second without changing the model's intelligence or capabilities. For Claude Opus 5 it is listed on one platform, the Claude API, through both the Messages API and Managed Agents; neither Google Cloud platform nor Microsoft Foundry lists it. To obtain access, contact your account manager. Messages API requests to this model must also include the `fast-mode-2026-02-01` beta header.